**`repository_writable` (Claude Tag API)**

The code `repository_writable` comes with status `400` from the beta Claude Tag API, which only Claude Enterprise organizations can use. It appears when a request carries `read_only_repositories` alone and one of its added entries names a repository that the Bundle grants write access to. An entry is "added" when a current read doesn't show it in the same list.

```text
read_only_repositories: the bundle grants write access to what an entry names; send `repositories` too; `details.repositories` lists each one
```

Send `repositories` as well to make the repository read-only, or drop the entries in `error.details.repositories` to keep write access.